**Can I script `put-account-data-retention` once and run it across all our AWS accounts?**

No, limit it to accounts that have zero data retention (ZDR). In those, this command sets Amazon Bedrock's retention mode to `none` for the `bedrock-runtime` endpoint:

```bash
aws bedrock put-account-data-retention --mode none --region us-east-1
```

One run isn't enough, since the step is done in each AWS region you use. Skip any account or project that serves Claude Fable, because `none` can block Claude Fable; contact your Anthropic account team about those. Ask the team first as well if the account or a project was set up for Enterprise Frontier Safeguards. Before running the command, check your other models and note the current mode so that you can restore it.